The `agent_toolset_20260401` entry below is complete as written for a Claude Managed Agents agent that uses the built-in tools under the `auto` permission policy and has no web access through tools. It goes in `tools` on `client.beta.agents.create` in the Python SDK.

```python
{
    "type": "agent_toolset_20260401",
    "default_config": {"permission_policy": {"type": "auto"}},
    "configs": [
        {"name": "web_fetch", "enabled": False},
        {"name": "web_search", "enabled": False},
    ],
}
```

`default_config` holds the policy, and `configs` disables the two web tools by name. With `auto`, a tool call can pause for your approval; in an unattended run, reply `deny`.